Each time his script grants someone access, Andre, an IT administrator at a publishing house, writes a log line built from his own input variables. He would prefer to record what the server actually confirmed.

The response from the Claude API's Create Workspace Member endpoint (`POST /v1/organizations/workspaces/{workspace_id}/members`) gives him that record. After adding a user to a Workspace, the endpoint returns a `WorkspaceMember` object with four fields. `type` names the object type, `user_id` and `workspace_id` are strings identifying the user and the Workspace, and `workspace_role` holds the member's role:

```json
{
  "type": "workspace_member",
  "user_id": "user_01WxYzAbCdEfGhJkMnPqRsTu",
  "workspace_id": "wrkspc_01AbCdEfGhJkLmNpQrStUvWx",
  "workspace_role": "workspace_admin"
}
```

Andre changes his log line to read `user_id`, `workspace_id` and `workspace_role` from this object, so each entry states who joined which Workspace and in what role.